`refresh.token_endpoint_auth.type` tells Claude Managed Agents (beta) how to authenticate the call that refreshes the access token of an `mcp_oauth` vault credential. It takes one of three values. `none` is for a public client. `client_secret_basic` uses HTTP Basic authentication with the client secret. `client_secret_post` places the client secret in the POST body, as in this Python fragment of a `refresh` block:

```python
"token_endpoint_auth": {
    "type": "client_secret_post",
    "client_secret": "abc123...",
},
```